**How can my platform see what each linked customer is using?**

*We just turned on Anthropic's linked billing so our customers pay for their own Claude calls. Where do I look to see usage per customer?*

You have two options. Linked billing, the beta feature that lets customers link their own Claude Console organization to your app so that Anthropic bills them directly, exposes per-customer usage in the Claude Console on the User profiles page, where you select the customer. It also exposes it through the Usage and Cost Analytics API, which is itself in beta, when you group results by `user_profile_id`. A user profile is the record you create for each paying customer organization. You see usage and your own cost, but never what the customer actually pays.